**Reading a Claude Managed Agents `networking` block field by field**

The outbound network access of a Claude Managed Agents cloud container is decided by the `networking` block of its environment, the reusable template that the container is created from. A block with every `limited` option filled in looks like this:

```json
{
  "networking": {
    "type": "limited",
    "allow_package_managers": true,
    "allow_mcp_servers": true,
    "allowed_hosts": ["api.example.com"]
  }
}
```

**`type`** selects one of two policies. With `limited`, nothing is reachable until one of the three fields below opts in. The other value, `unrestricted`, grants full egress, with a general safety blocklist as the only exception.

**`allow_package_managers`** defaults to `false`. Setting it to `true` lets the container reach package registries, PyPI and npm among them.

**`allow_mcp_servers`** also defaults to `false`. When it is `true`, the MCP server endpoints configured on the agent are permitted, and their hostnames need no entry in `allowed_hosts`.

**`allowed_hosts`** names further destinations. Matching is strict, as the table shows:

| Entry | `example.com` | `www.example.com` |
| --- | --- | --- |
| `example.com` | matched | not matched |
| `*.example.com` | not matched | matched |

In the block above, `api.example.com` therefore admits that single host and none of its siblings.

None of the three opt-in fields is required. A block containing only `"type": "limited"` is valid, and both flags then stay at their `false` defaults with no hosts listed. Any subset works too: an agent that calls one internal API and installs nothing can supply `allowed_hosts` alone.